**Q: I wrote my own harness for MCP servers back in the day. What did Anthropic's MCP connector actually change?**

It moved that work into the Anthropic API. Before the MCP connector was announced on May 22, 2025, connecting Claude to Model Context Protocol (MCP) servers required developers to build their own client harness to handle the connections. With the connector, the Anthropic API handles connection management, tool discovery and error handling automatically, and the developer adds a remote MCP server URL to the API request. Anthropic said this dramatically reduces the complexity of building tool-enabled agents. The connector was released in public beta.